Getting a peer comparison spreadsheet that matches how a team reads it depends on what the request specifies. A strong request states the number of peers (five public ones, for instance), asks for valuation multiples and operating metrics for each, requests a brief explanation of why those peers were selected, and ends with "Please use the comps analysis skill." Describing the output format and naming the skill in one prompt is the recommended way to use the Claude for Financial Services Skills, which are in research preview with waitlist access.